**Q: Our agency already has an AWS GovCloud account. My guess is that this alone doesn't get us Claude Mythos 5.2 and that there's some vetting step. Correct?**

Correct. Access to Claude Mythos 5.2 in AWS GovCloud (US) is limited to organizations verified through Anthropic's Cyber Verification Program (CVP), and those organizations must also meet additional eligibility requirements. Anthropic's stated reason, in its November 30, 2026 announcement, is to keep advanced capabilities in the hands of defenders. Applying is no guarantee of access either, since Anthropic says plainly: "Not every applicant will qualify." Organizations that are approved use Mythos 5.2 through Amazon Bedrock in AWS GovCloud (US).